`RemoteCommand` and `RequestTTY` must both come out of the `~/.ssh/config` entry for a container's host machine when Claude Desktop reaches that container through a `ProxyCommand` that runs `ssh` to the machine. If the entry for the machine, say `build.example.com`, still sets either one, `ssh` reports `Cannot execute command-line and remote command.` or `Bad packet length`. Removing them has a side effect: `ssh build.example.com` then opens a shell on that machine, not in the container.